# Comparing CLAUDE.md, skills and hooks for directing subagents in Claude Code

A subagent is an isolated Claude instance with its own context window that performs a task and returns only the result. Anthropic's April 7, 2026 guide to Claude Code subagents describes several ways to make delegation to them routine, and three of them differ mainly in what sets them off.

| Mechanism | What it is | When it takes effect |
|---|---|---|
| CLAUDE.md | A file of rules for when Claude should use subagents | Always loaded, read at the start of every conversation |
| Skill | A reusable workflow | On demand, by explicit invocation or when the task matches the skill's description field |
| Hook | A user-defined shell command, HTTP endpoint or LLM prompt | Automatically, at specific points in Claude Code's lifecycle |

**CLAUDE.md** holds policy. Custom subagents establish who the specialists are, and CLAUDE.md says when to call on them, so behavior holds steady across sessions and teammates without anyone having to remember a request. The guide recommends it when code reviews should always go through read-only subagents, when a project has research patterns Claude should follow, or when team members and sessions need consistent behavior.

**Skills** differ in scope. Because CLAUDE.md shapes every interaction while a skill loads only when needed, a workflow that should be available without applying to every prompt belongs in a skill.

**Hooks** respond to events and can run subagent tasks with no manual invocation. The guide names three cases for them: every commit should be reviewed automatically before it is created, security checks should run without anyone remembering to ask, or CI-like quality gates belong in the local development process.